**New to Claude Code here. Is there a way to get updates that are a bit more tested instead of the bleeding edge?**

Yes. Claude Code has two release channels, chosen with the `autoUpdatesChannel` setting, and both auto-updates and the `claude update` command follow the one you pick.

`"latest"` is the default. It brings you new features, support for new models included, as soon as they ship. `"stable"` is the one you're after: it runs a version that's typically about a week old and skips releases that had major regressions.

If you installed through Homebrew, apt, dnf or apk, this setting doesn't pick your channel. Homebrew selects it by cask name, and the apt, dnf and apk installs select it by repository.